Which tool was called, with what arguments, and under what identifier? For a Claude Messages API request to `claude-opus-5-6` that offers tools, the answers arrive in one block of the response content, under `name`, `input` and `id`. The turn can also include a text block with a remark such as "Let me check the weather." The block that describes the call is recognized by its `type`, which is `tool_use`.

```json
{"type": "tool_use", "id": "toolu_abc123", "name": "get_weather", "input": {"location": "Paris"}}
```